**Is there a way to get Claude to find me a plumber or builder near me in the UK?**

Yes. Checkatrade is a plugin in the Claude marketplace, listed at claude.com/marketplace/plugins/checkatrade, and it does two jobs: it finds local tradespeople in the UK, and it books fixed-price jobs. Both happen without leaving Claude. The listing sums this up as "Find trusted local tradespeople and book fixed-price jobs — without leaving Claude." The page has an "Add to Claude" link for adding the plugin. After that, you supply a UK postcode and a plain-English description of the work, and Claude returns local results that you can compare.